**Q: Claude.ai security problem, nothing to do with MCP. In scope for the anthropics/claude-ai-mcp policy?**

No. The SECURITY.md file of the anthropics/claude-ai-mcp GitHub repository lists "General Claude.ai security issues unrelated to MCP" as out of scope. That repository is for announcements and community feedback about MCP (Model Context Protocol) integration in Claude.ai, and the issues its policy names for reporting all involve MCP, such as vulnerabilities in Claude.ai's MCP Connector. The same file's reporting instructions still ask that a vulnerability related to Claude.ai or MCP integration go through Anthropic's responsible disclosure program at https://www.anthropic.com/responsible-disclosure, and not through public GitHub issues.